**When Shift+Enter submits in VS Code, Cursor, or Zed**

Shift+Enter needs one setup step before it adds a newline to a Claude Code prompt in Zed, Cursor, VS Code, Devin Desktop, or an Alacritty version earlier than 0.16. These terminals need a keybinding in their own configuration file, and Claude Code can write it for you. Start Claude Code in the host terminal itself, outside tmux and screen, so that the host's configuration can be written, then enter this command once:

```
/terminal-setup
```

Sessions inside tmux need tmux configured for Shift+Enter as well.